Step 2b of "Agents that remember", a Code with Claude 2026 workshop on Claude Managed Agents, reruns an earlier experiment with memory added. In the first round, one session was told about a conference talk and a second session, asked to recall it, had no idea. Step 2b repeats that write test and recall test with one memory store, a persistent store that the agent reads and writes across sessions, attached to both. The agent ID in `$AGENT` and the environment ID in `$ENV` stay the same, and only the sessions are new.